**Four pieces of a structured outputs request written in PHP**

A PHP request for schema-shaped JSON from Claude Opus 5.6 states a token limit, the conversation, the model and the output configuration. The conversation is a list of arrays, each holding a `'role'` and its `'content'`. The output configuration carries the JSON schema that the response follows, a feature called structured outputs.

```php
$client = new Client();

$message = $client->messages->create(
    maxTokens: 1024,
    messages: [['role' => 'user', 'content' => 'Extract the sender: From Dana, re: renewal.']],
    model: 'claude-opus-5-6',
    outputConfig: OutputConfig::with(format: JSONOutputFormat::with(schema: $schema)),
);
```

Here `$schema` is an associative array. In the Claude PHP SDK, those four pieces are the named arguments `maxTokens:`, `messages:`, `model:` and `outputConfig:` of `$client->messages->create()`.